**Does Claude send emails or pay bills on its own for a small business?**

An owner connecting email, social and payment tools may wonder whether a message, post or payment could go out unseen. It can't: Claude shows the result first, and the action waits until the user says so. Drafting, proposing and staging are as far as a skill goes before approval. That rule covers the skills in Claude's Small Business plugin, offered with Pro, Max, Ultra, Team and Enterprise plans.